Part number, production work order number, sales order number, lot number and asset ID are the keys of five tabs in the workbook that `data-consolidate` emits in the claude-for-manufacturing plugin. They belong to `parts` (description, standard cost, UOM), `production_work_orders`, `sales_orders` (a row per order line with customer, part, qty, promised date, price), `lots` (a row per lot or batch) and `assets` (a row per machine, with location). Any further input counts as an entity too, receives a separate tab, and is never folded onto one of these five. The consolidated dataset contract calls them anchors.